**`wrong curve` while testing TLS for Claude**

*Requested `https://code.claude.com/docs` from our app server. Handshake died with `wrong curve`. Meaning?*

That URL uses P-384, the key type that the certificates for `api.anthropic.com`, `platform.claude.com`, and `claude.ai` are changing to, so it works as a compatibility test for Claude API traffic. A handshake failure with an error such as `wrong curve` tells you this setup needs a change: enable TLS 1.3, which is the recommended fix, or enable the P-384 curve (`secp384r1`).

Make sure the test reflected production. The request should use the same client, the same proxy, and the same TLS settings that you use for Claude. If a proxy or gateway sits in the path, apply the fix to its outgoing connections, and leave your existing TLS versions and curves enabled.